A real-estate listing service changed its settings for where Claude requests are processed, and an engineer wants to confirm that every team's traffic follows the new setup. The legacy Usage and Cost API for Claude Console organizations tracks data residency controls through the `inference_geo` dimension, which is useful for verifying geographic routing across an organization. Adding `group_by[]=inference_geo` to a usage request splits tokens by geo. To see a single geo, the engineer filters with the plural `inference_geos[]`:

```bash
curl "https://api.anthropic.com/v1/organizations/usage_report/messages?\
starting_at=2026-02-01T00:00:00Z&\
ending_at=2026-02-08T00:00:00Z&\
inference_geos[]=us&\
group_by[]=model&\
bucket_width=1d" \
  -H "anthropic-version: 2026-10-21" \
  -H "x-api-key: $ANTHROPIC_ADMIN_KEY"
```

This Admin API call shows daily `us` usage by model. The filter accepts three values: `global`, `us` and `not_available`.